`No agent ID` on the first request to the assistant-ui × Claude Managed Agents quickstart likely means `ant apply agents environments` hasn't run in that directory, so no `claude-lock.json` sits beside `package.json`. It may also have stopped partway, in which case the fix is to run it again and read its output. A 404 on the first call has two likely causes: the organization has no Managed Agents access, or the agent recorded in `claude-lock.json` was archived. For an archived agent, `ant apply` says so and `--force` creates a replacement.